The Common Room plugin's weekly-brief command tells Claude to build its weekly prep briefing by following a skill from the same plugin, named weekly-prep-brief. The plugin, which is partner-built and published in Anthropic's knowledge-work-plugins GitHub repository, equips Claude with ten skills for common rep workflows. In `commands/weekly-brief.md`, the line that introduces the command's four numbered steps names the skill directly:

```
Follow the weekly-prep-brief skill:
```